**In what format does the plan-payroll skill hand over its final recap? I assumed it just writes a .md file.**

That assumption is mistaken. The plan-payroll skill, part of Anthropic's Small Business plugin in the GitHub repository anthropics/knowledge-work-plugins, tells Claude never to default to a markdown file. Its last step, Step 4, is a recap of the cash verdict, the reminders sent, the projected position and the staged payroll run, and that recap goes out in whatever format the owner has stored. Claude finds the choice by reading `Output preference` in the `## Business context` block, a rule that comes from the plugin's shared style guide, `shared/artifact-style.md`. Markdown is still available, but it is used when the owner's stored preference asks for it.